A freelance bookkeeper has three clients on three systems, Xero, NetSuite and MYOB, and none is linked to Claude. She wants to gather the right material before starting each month's close.

The month-end-prep skill in Anthropic's Small Business plugin sets a fallback for each missing connector.

For Xero, Claude asks for two exports: the Profit and Loss report, and the Account Transactions report with all accounts selected. It also asks for the unreconciled line count from the bank reconciliation screen, because no export carries that number.

For NetSuite or MYOB, Claude asks for the month's profit and loss report and the transaction detail as two exports. MYOB holds no bank balances, so the bank side of that client's close comes from a statement, which she should collect too.